Elena maintains an AI application that connects to many outside context providers. She keeps a hand-edited spreadsheet recording which protocol versions each provider accepts and what each can do, and it regularly goes stale.

The Model Context Protocol (MCP), as documented in version 2026-07-28, lets her application ask directly. Discovery is part of the MCP data layer, the JSON-RPC 2.0 based protocol between clients and servers. An MCP client, the component that holds the connection to a server, sends the `server/discover` request to query three things about that MCP server: the protocol versions it supports, its capabilities and its identity. Capabilities are the features and operations a server supports, such as tools, resources or prompts. Elena can have each client issue `server/discover` and use the answer in place of her spreadsheet.